Resending the same message is the recovery step for one authentication failure in Claude Code cloud sessions. A user who submits a prompt in a cloud session and gets an authentication error that blames a possible temporary network problem should submit it once more. The exact text that calls for this retry is `Authentication error · This may be a temporary network issue`.